**Q: I listed only `userPrompts` in `otlpContentCapture`, so I expected just what people typed. Why am I seeing Claude's replies?**

The category is broader than its name. In Claude Desktop on third-party (3P), `userPrompts` exports user message text, conversation titles, and the names of users' projects to your OpenTelemetry collector. By default it also exports model responses, even when `assistantResponses` isn't in the array, and those responses include the messages Claude sends partway through a task.

There is one more item to know about. With `userPrompts` listed, a prompt from the Claude tab can carry the user's time zone and local time, unless the **Location metadata** switch is off.